Halting a calling campaign never waits: a pause or a stop goes through without a confirmation step. Starting a campaign does need a second confirmation before anything changes, and so do discarding a draft and deleting either an agent or a phone number. ThunderPhone describes these rules as safety behavior of the ThunderPhone connector, which lets Claude run AI phone agents.